Tomás owns his startup's Claude organization and worries that one busy Slack channel could eat the budget. His current method is to check usage every Friday and hope.

Claude Tag, in beta on the Team and Enterprise plans, has spend limits that a Primary Owner or Owner sets from the usage settings in the admin console. The organization-wide limit is a hard cap on total Claude Tag spend across all channels, and spend can't go past it. On top of that cap, Tomás can put a per-channel limit on any individual channel, including the busy one. Channels added later inherit a default limit. Threshold alerts reduce the need for his Friday check, because admins are notified when spend reaches 75% and again at 95% of any limit.